**Stopping repeated permission requests on dashboard pages**

If a metrics pull keeps pausing because Claude requests permission on each dashboard page, persistent access to that site removes the interruptions and makes navigation across many pages much faster. Such access should go to trusted work tools, with Amplitude and Mixpanel as examples. Users of Claude in Chrome, the extension for paid plans, grant it by opening Settings → Permissions and turning on "Always allow actions on this site" for those tools.